A startup launching a social network for hobby photographers has a whiteboard reading "block bad stuff" and nothing more specific. The developer wants to see what a concrete set of labels looks like before asking Claude to moderate posts.

Content moderation with Claude works from a well-defined list of unsafe categories, which are the kinds of content the application wants flagged. A sample list for a social media platform has twelve entries, shown here in Python:

```python
unsafe_categories = [
    "Child Exploitation",
    "Conspiracy Theories",
    "Hate",
    "Indiscriminate Weapons",
    "Intellectual Property",
    "Non-Violent Crimes",
    "Privacy",
    "Self-Harm",
    "Sex Crimes",
    "Sexual Content",
    "Specialized Advice",
    "Violent Crimes",
]
```

These categories are a sample and can be customized to fit the product. The startup arrives at its own version by creating example posts that should and should not be flagged, including edge cases, and then reviewing them to settle the final list.